**Q: Finance recalculated the cost of one eval run from our Claude API usage and got a different figure than the harness reported. Is somebody wrong?**

Possibly neither of you. An eval harness keeps its own cost ledger, and it may count prompt-cache reads and writes differently from the Claude API, which bills exact token counts from the cache breakpoints. The same run can differ materially in reported cost under two accountings.

Look at how the ledger prices cache reads and writes before quoting any absolute cost, and state the billing basis for every cell (model and effort combination) you report. In one measured migration, a 43% saving against the old-model baseline on the harness's ledger became about 40% once both arms were re-priced the way the API bills cached tokens.